**Per-message effort (beta) with Claude Fable 5.2**

Per-message effort is a beta Messages API feature that changes effort partway through a conversation. Effort controls how deeply Claude Fable 5.2 thinks. The change is sent as a message with `role: "system"`, in place of editing `output_config.effort` from one request to the next, and it keeps the conversation's prompt cache hits. Use it only on a platform that supports the feature. Code migrating from Claude Fable 5 that changes effort between requests should move that change into such a message.